An architect starts each conversation about the library renovation by retyping the client's preferences and the agreed terminology. She also repeats her own writing preferences in unrelated chats. Her firm uses Claude Desktop on third-party (3P).

Memory removes the retyping. In a Chat conversation inside a project, Claude can read, add to and update the project's memory, a set of notes that chats and tasks in that project share. Holding the renovation conversations in one project gives them all the client notes.

Her personal preferences belong in the user's memory. In Claude Desktop 20.3155.0 or later, Claude can read, add to and update it in a conversation outside a project, and tasks outside a project share those notes. Memory is not used for conversations outside a project before version 20.3155.0 or in Claude for Government, and it isn't used while memory is paused.